At a manufacturing company, outbound traffic passes through a corporate egress proxy, and the proxy service that Bogdan maintains has `XDG_DATA_HOME` set in its systemd service file. He isn't sure that the stock upgrade commands fit his VM.

They need adjusting. When he updates Claude Code's self-hosted Agent Proxy, `claude self-hosted-agent-proxy download` should use the same key file and corporate egress proxy settings as `claude self-hosted-agent-proxy doctor`. Because his unit sets `XDG_DATA_HOME`, both commands also need `env XDG_DATA_HOME=<path>` after `-H`:

```bash
sudo -u agent-proxy -H env XDG_DATA_HOME=<path> /var/lib/agent-proxy/.local/bin/claude self-hosted-agent-proxy download --key-file /etc/agent-proxy/agent-proxy-key
sudo -u agent-proxy -H env XDG_DATA_HOME=<path> /var/lib/agent-proxy/.local/bin/claude self-hosted-agent-proxy doctor --key-file /etc/agent-proxy/agent-proxy-key
```

Bogdan replaces `<path>` with the unit's value and uses his unit's account and `claude` path. The `env` addition applies only when the unit sets that variable.